An online locksmith school has a Java lesson generator and a PHP student forum. A colleague's Python notes say that automatic resending of declined requests works through `client.beta.messages`, but neither codebase spells the call that way.

The feature is the Anthropic SDK's refusal-fallback middleware. Once registered, it resends a request that ended in `stop_reason: "refusal"` to a fallback model. It covers one call path, written in each language's style:

| SDK | Call path |
| --- | --- |
| Java | `client.beta().messages()` |
| PHP | `$client->beta->messages` |
| C#, Go | `client.Beta.Messages` |
| All other SDKs | `client.beta.messages` |

The lesson generator therefore sends requests through `client.beta().messages()`, and the forum through `$client->beta->messages`. Using the right path does not switch the feature on, because each service must also register the middleware. Streaming requests may still receive a refusal without a resend.